Mantic is a listing in the Claude marketplace that carries the tagline "Explore judgemental forecasts" and can be added to Claude. Its listing names five things it helps users do. It helps them find forecasting questions, inspect probabilistic forecasts along with the reasoning behind them, explore curated dashboards, review historical forecasts, and examine cumulative probability distributions.